**How to create the resources for the `docker-memory/` Managed Agents demo**

`docker-memory/` is one of four poller demos for self-hosted Claude Managed Agents sessions in Anthropic's claude-quickstarts repository. All four define their resources as files.

1. **Look at the files.** The agent is under `agents/` and the environment under `environments/`. In `docker-memory/` there is also a memory store under `memory_stores/`. The file `environments/self-hosted.yaml` carries the setting that makes the environment a work queue rather than a sandbox template:

```yaml
config: {type: self_hosted}
```

2. **Apply them from the demo's own directory.**

```sh
ant apply .
```

This creates the resources and records their IDs in `claude-lock.json`, which the demo's scripts read. Location matters. `ant apply` walks whatever directory it is given, and it writes the lockfile beside the first directory it is run from, finding that file again from any directory below. A lockfile in the parent `self-hosted-sandboxes` directory would capture the poller demos' IDs in a place where their `start.sh` does not look.

3. **Mint the environment key.** You do this in the Console, for the environment that `ant apply` created. It is the one manual step.

4. **Re-apply after edits.** Running `ant apply .` again after changing a file updates the same resources.

At run time, a host process polls the queue with the environment key, and each claimed session gets its own short-lived sandbox. In this demo the host process is the `ant` CLI poller, and the sandbox is a Docker container running the Python SDK's `EnvironmentWorker`. The worker downloads the session's memory store to `/mnt/memory/...`, syncs edits back, and exits.